**Q: Our self-hosted Claude Managed Agents deployment uses workload authorization grants. Anything special to watch for before I restore an older database backup?**

Yes. Restoring a database backup can remove the credentials that belong to your workload authorization grants. Grants have their own rollback rules, and you should read those before you start the restore, not partway through it.

This check applies to deployments that use workload authorization grants. It comes on top of the general effect of a restore on self-hosted Claude Managed Agents, which is that everything clients have written since the backup started is discarded.